**Q: Quick terminology check for Claude Platform: which control covers stored data, and which covers where the model runs?**

Workspace geo controls where data is stored at rest. Inference geo controls where model inference runs. Both belong to data residency, the Claude Platform feature for location controls.

One way to keep them apart is to ask what is happening to the data. If a model is processing a request, that's inference, and inference geo is the control. If data is sitting in storage, that's data at rest, and workspace geo is the control. They answer two different location questions, so look at both when you're describing where your Claude workload lives.